**Which Zoom MCP tool uses `meeting:read:search`**

The OAuth scope `meeting:read:search`, described as "Search and view meetings", is the requirement for one of the four tools on the main Zoom MCP server. That tool accepts a query in `q`, a date range in `from` and `to`, and the parameters `page_size` and `next_page_token`. The Zoom plugin's `zoom-mcp` skill, in Anthropic's knowledge-work-plugins repository, flags none of them as required. Its name is `search_meetings`.

```text
search_meetings
  q: "Q4 planning discussion"
  from: "2026-03-01"
  to: "2026-03-06"
```